On an overnight inventory audit for a chain of hardware stores, the client's connection to the agent times out at 2 a.m. and is reopened a minute later. The morning log jumps from aisle 4 to aisle 9 with nothing in between, and the developer suspects that the agent skipped work.

The hole is in what the client received. In Claude Managed Agents, the session event stream at `GET /v1/sessions/{id}/events/stream` uses Server-Sent Events (SSE) and has no replay. After a drop, such as an httpx read timeout or a network blip, a new connection carries only events emitted after it opened. Whatever the session emitted during the gap is lost from the stream.

Those events can still be read from the session's paginated history at `GET /v1/sessions/{id}/events`. Fetching that list on every reconnect and deduplicating by event ID fills in the missing aisles.